**Some history-edit repairs can change behavior**

Making Claude API request code append-only protects `thinking` blocks on preserved-thinking models such as Claude Fable 5.1 and Sonnet 5.5+, but certain kinds of repair also affect behavior. Those call for one further measurement, provided the team has a way to score quality. It comes late in the sequence: first compare the two requests at the conversation's first break with `prefix_diff.py`, and continue only when every edit there is gone. The extra measurement is a re-run of the quality eval.